**Q: My impression was that the Benchling connector only retrieves records. Can Claude help with decisions, like what to test next or which programs look most promising?**

It goes beyond retrieval. With the Benchling integration, you can ask Claude for recommendations grounded in your data and outside context:

"Based on our last three in vivo results in Benchling and recent FDA guidance, what should we test next?"

You can also ask for portfolio insights that compare programs:

"Aggregate results from our top five Benchling programs and highlight which ones are showing the strongest early efficacy signals compared with industry benchmarks."

In both cases, the Benchling data Claude draws on is limited to what your existing Benchling permissions let you see.